The M5Stack Cardputer and Cardputer-Adv share a form factor and both use an ESP32-S3 chip, yet they take different firmware images, and flashing the wrong one boot-loops the device. In the m5-onboard skill of the cwc-makers plugin, the detection script `detect.py` cannot tell the two apart before UIFlow is flashed, as they have the same native USB-JTAG VID and there is no pre-flash I2C probe. The skill therefore tells Claude to ask which model is meant when a user says only "Cardputer" without "Adv".